Three failed credential requests to the Claude Tag API can share status `400` and still be told apart. Adding to a Claude Tag Bundle that holds 100 credentials yields `credential_limit_exceeded`. Trying to update or delete a read-only credential yields `credential_read_only`. Sending a 300-character `display_name`, which is over its 255-character maximum, yields no error code at all, as does any other breach of a field limit. The API is in beta and restricted to Claude Enterprise organizations.